Eleven headings organize what Anthropic's commercial-legal plugin learns about a contracts team. The first three describe the team and its tools: Who we are, Who's using this, and Available integrations. Playbook, Escalation, House style and Outputs follow, then Seed documents reviewed. The last three hold settings: Review preferences, NDA triage preferences and Playbook monitor settings. The user's complaint about current work is recorded in their own words as "The thing that hurts," under Who we are. This structure is the practice profile template in the cold-start-interview skill of the claude-for-legal repository.